Structured outputs on Claude Platform cover two features: strict tool use, enabled with `strict: true`, and JSON outputs. Both are ways to get schema-valid JSON. For Claude Fable 5.2 and Claude Mythos 5.2, structured outputs aren't available in an organization with customer-managed encryption keys, and the limit applies to both features. In such an organization, leave `strict` out of the request and have your own code validate the tool input.